**`httpx2` in an MCP server**

`httpx2` is an HTTP library that comes with the MCP Python SDK, the official Python library for MCP. An MCP server can use it to create one client that its tools share when calling a backend API. For a fictional room booking API, the client is set up near the top of `server.py`:

```python
import httpx2

api = httpx2.AsyncClient(base_url="https://booking.example.com")
```

The server's tools, such as one that finds rooms and one that books them, then reach the booking API through the `api` variable.